**`_browser_state` / `browserState`: tab checks left to you**

`_browser_state` (Python SDK) and `browserState` (TypeScript SDK) supply the state report for Claude's beta browser toolset. The SDK passes over three tab rules in that report. It doesn't check that tab IDs are unique, it doesn't check the number of tabs, and it doesn't always check that one tab is active. The Claude API does enforce these rules and rejects a report that breaks them.